A graduate student studying online communities runs the notebook for Anthropic's content policy enforcement cookbook, `guide.ipynb` in the claude-cookbooks repository. The evaluation results look short. She expected all 22 labeled samples and wonders whether something failed along the way.

Nothing broke. By default, the notebook's evaluation cell runs just 2 samples per domain, and the cookbook's README says this is to keep it cheap. The domains are the three kinds of content the cookbook works through: ad creatives, marketplace product listings, and comments and reviews.

To get the full evaluation table from the notebook, she sets:

```
RUN_FULL_EVAL=1
```

A second route skips the notebook. Running `python evaluation/run_eval.py` from `capabilities/content_moderation/` performs the full 22-sample evaluation as a script.